**Three situations that make classification urgent**

Do you hope to reach customers who aren't eligible? Does your product call Claude in several ways, for instance through a recap as well as a chat? Are you about to alter what customers can type in or view? A yes to any of these puts you among the teams most affected when offering customers Enterprise Frontier Safeguards (EFS) or, on certain models only, zero data retention (ZDR). The Claude Platform concept to work out is whether each offering is promptable, with open-ended instructions and output, or non-promptable, with one or both reliably limited.